A customer reorders a part the plant has run before, and the inside sales rep expects a price with no review, since there is nothing new to model. The rfq-to-quote skill in the Claude for Manufacturing plugin still pauses at Gate 3, its estimator review. A repeat part, or any line that has a routing for the current revision, has no model to display. Claude instead shows the estimator the operation list the line would be priced from and the tolerance reading, and nothing is priced until the estimator says yes. Because such a line has no geometry estimate to carry the approval, the yes is recorded in the intake form's `gates_passed`. The rep gets a price once that yes has been given.